Bench researchers, computational scientists and clinical researchers in the life sciences who have never used an AI tool can still start learning, because one Claude Academy course requires no AI background at all. Its lessons are short, between 2 and 7 minutes apiece, and most ask the learner to try something directly in Claude. That course is AI Fluency for Scientists, which is in beta.